**Where do I see all my skills in Claude Code, and why can I change visibility on some of them but not others?**

`/skills` lists them. Start typing to filter by name, description, or source, and press `t` to sort by token count. `Space` or `Enter` cycles the selected skill's visibility to Claude and to the `/` menu, and `Esc` saves your changes and closes the list.

Three kinds of skill can't be cycled there:

- skills that come from a plugin
- skills with `disable-model-invocation: true` in their frontmatter
- skills that have a `skillOverrides` entry in managed settings or in the `--settings` flag